AWS customers who wanted every Claude Platform feature while keeping AWS authentication, AWS billing and commitment retirement gained a new route on May 11, 2026. On that date Anthropic announced the general availability of an offering built for this combination, in which charges retire against a customer's existing commitments. Its name is the Claude Platform on AWS.